**Q: In a Slack group DM, I've seen Claude respond with "Claude is disabled in this channel." A coworker once got a note about needing a connected account. Same problem?**

They have different causes in Claude Tag. A group DM is a Slack direct message among several people, and either message can follow an `@Claude` mention there.

- **"Claude is disabled in this channel."** An admin turned Claude off for the workspace. Ask your admin about turning Claude on for the workspace.
- **"This workspace only lets people with a connected Claude account work with me."** An admin restricted who can use Claude. Only the sender can see this notice. The fix is for that person to connect their Claude account and then send the message again.